**Design note: routing spend cap requests in a large Claude Enterprise organization**

**Default flow.** A member who reaches their spend cap is shown an in-app prompt to ask for more. Claude Enterprise sends that request to the organization's Admins and Owners, who approve or deny it.

**Problem at scale.** The people who can approve and the person who holds the budget are usually not the same. Because of that gap, a request made in the product can sometimes sit for days before anyone decides.

**Design.** Follow the pattern common among large organizations and handle cap increase requests in the organization's own ticketing system. The Spend Limits API makes this possible. It belongs to the Claude Enterprise Admin API, which is in public beta, and it can list requests, approve them, deny them and set limits. The same API sets per-member overrides (limits for individual members) programmatically, which spares the platform team from entering each one by hand.

**Boundary.** Group caps, the per-member limits that all members of a group inherit, stay in organization settings.

**Decision rights.** The escalation split must be agreed when the caps are set, not after the first request arrives:

- *Routine requests* go to a named Owner, who approves within a range agreed with the budget owner up front.
- *Anything that would move a group cap or the organization ceiling* (the monthly total for the whole organization) is the budget owner's call, with the usage story attached.

Members should be told that this loop exists, which matters more than exactly where the split falls.